`anthropic-read` is the policy attached to the read IAM role in the Enterprise Frontier Safeguards (EFS) Terraform setup file for a customer-held Amazon S3 bucket. `ReadRetentionPrefixes` allows `s3:GetObject` and `s3:GetObjectVersion` under `slab/`, `media/`, `slab-manifest/` and their `safeguards-data/` copies. `ListRetentionPrefixes` allows `s3:ListBucket` and `s3:ListBucketVersions`, limited to those six folders by an `s3:prefix` condition. `DecryptThroughS3` allows `kms:Decrypt` on the bucket's key only through S3. The policy contains no grant to write or delete.